**Briefing: Three Zoom `:master` Scopes for Sub Accounts**

Among Zoom's classic OAuth scopes, the named permissions a Zoom app requests, three scopes ending in `:master` are described here: `tsp:master`, `tracking_fields:master` and `user:master`. All three descriptions refer to sub accounts. The details follow the classic scope reference in the Zoom plugin of Anthropic's knowledge-work-plugins repository.

**TSP.** The scope `tsp:master` is for viewing and managing a sub account's TSP account info, and it covers all eight TSP read and write APIs. By comparison, `tsp:write` covers four: adding, updating and deleting a user's TSP account, and setting the global dial-in URL for a TSP user. The scope `tsp:write:admin` has those four plus "Update an account's TSP information".

**Tracking fields.** Five APIs exist in the TrackingField category. Two of them, list and get, belong to `tracking_fields:read:admin`. The other three, create, update and delete, belong to `tracking_fields:write:admin`. The scope `tracking_fields:master` combines all five for sub account user tracking fields.

**Users.** The longest list of the three belongs to `user:master`, described as "View and manage sub account's user information". It includes creating, listing, getting, updating and deleting users, and updating a user's email, password, status and settings. It also covers getting a user's token, revoking a user's SSO token, bulk updating features for users and switching a user's account. Further APIs add, list and delete assistants, list and delete user schedulers, upload and delete profile pictures and Virtual Background files, and get user permissions and the user summary.